**`404` from the Linked billing unlink endpoint has two meanings**

A `404` from `POST /v1/user_profiles/{id}/unlink`, the unlink endpoint of Linked billing in Claude Platform OAuth (beta), means either that the user profile doesn't exist or that the beta header is missing. The header that this endpoint needs is:

```
anthropic-beta: user-profiles-search-2026-08-30
```

The status check, `GET /v1/user_profiles/{id}`, splits these causes apart. There, `404` signals a nonexistent user profile, while an absent beta header yields `400`.